Priya runs marketing for a small online furniture shop and already does much of her planning in Claude. She wants to look at her website's visitor numbers and adjust how they are measured without switching to a separate dashboard each time.

The plugin built for this job is Google Analytics by Markifact, available in the Claude marketplace. Markifact makes it, and its stated purpose is to report on and configure Google Analytics in Claude, which covers both halves of Priya's goal: reading the data and changing the setup. To find it, she can look under either of the two categories where it is listed, Marketing and Websites. The listing page has an "Add to Claude" button, which opens in a new tab.